Each December, a holiday-market app signs up pop-up vendors and removes their records in January. Its developer considers pinning every vendor's Anthropic record to a workspace, expecting to delete the records afterward and reuse the workspaces next season.

The record is a user profile, which lets Anthropic distinguish one end customer's Claude API traffic. Pinning means attaching it, by setting `user_profile_id` in Create Workspace or Update Workspace, after which inference requests through that workspace must carry the profile's ID.

The cleanup plan breaks here. An attached user profile can't be deleted until its workspace has been archived, and archiving is irreversible. Deleting a vendor's profile in January would therefore cost the app that workspace for good.

The developer can accept one permanently archived workspace per deleted profile, or skip attachment and send each vendor's `uprof_` ID in the `anthropic-user-profile-id` header on every request.